**Running tool-result clearing, compaction and memory together: demo results**

The Claude Cookbook demo published on March 20, 2026 ran three Claude API context features at once on a research agent that read eight documents. Tool-result clearing drops old tool outputs, compaction replaces the conversation with a summary, and the memory tool writes notes to persistent files. Context peaked at 169,938 tokens, against 335,279 for the unmanaged baseline, and the session ended after 13 turns at 13,749 tokens. The Python trigger settings below were tuned for demo visibility and are not a production recommendation:

```python
COMBO_CLEARING_TRIGGER = 200_000
COMBO_COMPACTION_TRIGGER = 180_000
```